To reach the credentials of a particular Claude Tag Bundle, a caller needs an Enterprise Admin API key, the Claude Tag API headers, and the Bundle's ID. The ID goes at the end of `https://api.anthropic.com/v1/organizations/claude_tag/bundles/{bundle_id}`, which is how every Bundle credential URL begins. These are the credential endpoints of the beta Claude Tag API, which is limited to Claude Enterprise organizations.